An engineering lead learns that her automated email feature has no human step, although company AI policy requires human review. She proposes noting the gap and launching anyway.

The default AI impact assessment template in the aia-generation skill (ai-governance-legal plugin, repository anthropics/claude-for-legal) does not allow that. Section 7, AI policy consistency, is a table listing each commitment from the AI policy section of `~/.claude/plugins/config/claude-for-legal/ai-governance-legal/CLAUDE.md`, with a rating of 🟢, 🟡, 🟠 or 🔴 and notes.

If any item is 🟡 or worse, either the policy must be updated before deployment or the design must change. In the template's words: "One of them has to change — not both flagged and left open." For a policy that requires human review and a deployment with no human step, the skill says that the design needs to change.